An audiobook studio's production tracker has a method with a local variable of type `List<Book>`. The developer hopes to hand that type over as the shape of Claude's answer and skip writing another class.

The Claude Java SDK can't build a valid JSON schema for structured outputs from that variable. The cause is generic type erasure. Java keeps generic type information for fields in the class's metadata, while erasure applies in other scopes, local variables included.

Holding the list in a field solves it:

```java
static class Book {
    public String title;
    public String author;
}

static class BookList {
    public List<Book> books;
}
```

A schema can be derived from `BookList.books`, since the field's `List<Book>` type survives in the metadata. The tracker passes `BookList.class` to `outputConfig(Class<T>)` and reads the books from that field.